**Avoiding a rejected request when the old thinking setting carries over**

A model switch on Claude Platform fails with a 400 error if the request keeps a thinking type that the new model doesn't take. Verify support in advance whenever your code currently sends one of these:

```text
thinking: {"type": "disabled"}
thinking: {"type": "between_tools"}
```

Acceptance by the model you are leaving isn't the test; confirm the list of thinking types for the Claude model you are moving to.